**Q: My understanding is that with tools like Claude Code the agent does the implementation grind and I keep the design decisions. Have I got that right?**

Yes, that matches how Anthropic describes the split. Its article on the key benefits of transitioning to agentic coding, meaning AI agents that execute entire development tasks autonomously, says agents handle the implementation details while the developer focuses on architecture, user experience, and business logic. It adds that this autonomous execution spans the whole development workflow. On readiness, Anthropic's position in the article is that the technology has matured from an experimental concept into production-ready systems that developers can rely on daily.